**Does What If the Tactician Built This just list my options and stop there? I assumed it ignores what the other party does next.**

That assumption is mistaken, going by the plugin's own listing in the Claude marketplace. The listing for What If the Tactician Built This, made by Lex from SigmaStudioz, says the plugin will "Play each real option forward to its end state, including how the other side will answer." Each real option is followed through to where it finishes, and the other party's reply is counted as part of that path. This matches the stated use of the plugin's skill, `what-if-the-tactician-built-this`, which is negotiation strategy for cases where a counterparty can respond and a deadline constrains the next move.